The 7 calendar days for responding to a Safety Case are measured against when your team writes its response file, not when Anthropic reads it. A Safety Case is a request from Anthropic, in Enterprise Frontier Safeguards (beta), to investigate a set of messages, and the response file reports your determination. If the file is valid and was written inside the period, it counts even when Anthropic's scheduled check reaches it afterward. A Safety Notice's `respond_by` time doesn't extend the 7 days.